**Q: I wrote a `PreToolUse` hook for my Claude Agent SDK agent that says yes to every shell command, which is a bit reckless, I know. Would it also approve something like wiping the home directory?**

Your hook's approval doesn't cover that. In the Claude Agent SDK, a `PreToolUse` hook that returns `allow` can't approve an `rm` or `rmdir` command whose target Claude Code recognizes as a critical path. `rm -rf ~` is an example of such a command.

The limit depends on Claude Code recognizing the target as critical, so it isn't a block on every deletion. A hook's `allow` also doesn't skip deny rules or ask rules, which Claude Code evaluates after hooks regardless of the hook result.